**Checking that a downloaded eligibility list file matches its version**

Two checks follow every eligibility list download from the Claude API: measure the length of the local copy, and compute its SHA-256. If even one of the two results differs from what the version records, repeat the download. The reference values to compare against are the version's `file.size_bytes` for length and `file.sha256` for the hash. This applies to files obtained through Download Eligibility List, a beta endpoint that only platforms approved by Anthropic for this can call.